Every Monday, Carlos, who owns a pet-supply store, wants one quick answer: did his Facebook, Instagram and TikTok ads do better or worse than before, what is going wrong, and what should he do next? He doesn't want anything changed while he looks.

The Adspirer Social Ads plugin for Claude, made by Adspirer, includes a command for this check:

```
/performance-review
```

It produces a read-only scorecard for his Meta (Facebook and Instagram) and TikTok campaigns, compared with the previous period. The scorecard comes with the top problems and next actions. Since it is read-only, running it does not modify his campaigns. Carlos connects his accounts first with the plugin's `/setup` command, then runs `/performance-review` when he wants the comparison.